Beta headers and the agent loop both change when computer use code moves to Claude Sonnet 5.6. Up to two headers go away: the one that belonged to the old computer use tool, and `fine-grained-tool-streaming-2025-05-14` if the request sends it, because that one triggers a 400 error in the new setup. The request and the loop need revising because Claude Sonnet 5.6 can send several actions within a single turn. All of this follows from swapping the earlier tool for the `computer_toolset_20260801` toolset.